**Calling a different family of Bedrock inference profiles**

Every model ID that a self-hosted Claude Managed Agents server sends to Amazon Bedrock gets `us.anthropic.` in front by default, and the result names a cross-region inference profile. If you want another profile family, the optional `model_id_prefix` key supplies the replacement text. It sits beside `provider` and `region` in the settings file, as does a second optional key, `model_id_overrides`.

```yaml
inference:
  provider: bedrock
  region: us-east-1
  model_id_prefix: global.anthropic.
```